A crowdfunding site's release-notes agent reads a repository and uses a project tracker's MCP server, whose login tokens are renewed at a different hostname. The developer wonders whether that second hostname needs attention.

It does. A self-hosted Claude Managed Agents server connects to the MCP servers that you allow and to the Git hosts that you allow for the repositories that sessions use. It also connects to the OAuth authorization servers that you list for workload authorization grants.

Token endpoints carry an extra condition. The server reaches an endpoint that refreshes `mcp_oauth` vault credentials only if the endpoint's host is in `mcp.allowed_hostnames`. The same setting limits the token endpoints that the listed authorization servers name. For the tracker's `mcp_oauth` credential to be refreshed, the developer puts the renewal host in `mcp.allowed_hostnames`.